**Q: I'm fairly new to Claude Code. My custom commands lived under a namespace called `claude-ai`, and after one update they vanished. What happened, and do I have to rename everything?**

You most likely hit Claude Code 2.1.282. That version stopped loading skill folders, command files and workflow commands in the `anthropic-skills` or `claude-ai` namespace. A plugin with one of those names still loaded, but it yielded name ties to synced skills, meaning the synced skill won when names matched.

For `claude-ai`, renaming is unnecessary once you update. Claude Code 2.1.283 reverted the reservation of that name, and skills, commands and workflows named `claude-ai` load again. The revert named only `claude-ai`, not `anthropic-skills`.